Turning a planned K-12 lesson into finished, consistent documents takes four stages in one Anthropic skill: writing a common JSON baseline after reading the references, producing all the documents without waiting for another turn, ending with a satisfaction question and options for iterating, and handling later changes so that no document drifts from the others. These stages are labeled 5a through 5d. Together they form the single-turn Output step, Step 5, of the `k12-lesson-plan-creation` skill in the anthropics/k12-teacher-skills repository.